**Finding the workspace a spend limit applies to**

Which workspace does a spend limit apply to? On an effective spend limit row from Anthropic's Terraform provider, the answer is given as the workspace's tagged ID, held in a read-only string called `workspace_id`. No other attribute is listed beside it. The string belongs to the `workspace` variant, which the `anthropic_beta_effective_spend_limits` data source defines in two places on each entry of `items`: the `scope` block and the `source` block.

```text
items.source.workspace
  workspace_id (String)

items.scope.workspace
  workspace_id (String)
```